**Q: I assume the margins in the S&P Global earnings preview skill are just profit over revenue for each quarter, and that growth compares against the same quarter last year. Have I got that right?**

Yes on both counts. In Phase 6 of the `earnings-preview-single` skill, from the S&P Global plugin in Anthropic's financial-services repository, both margins are computed per quarter, and revenue growth is year over year (y/y):

- Gross margin % = gross_profit / revenue
- Operating margin % = operating_income / revenue
- Revenue y/y growth % = (current quarter revenue − year-ago quarter revenue) / year-ago quarter revenue

The skill's sample output for ticker D shows gross profit of 1238100000 over revenue of 3810000000, a 32.5% gross margin for Q3 2025. Against Q3 2024 revenue of 3486000000, growth is +9.3%.